**Memory stores with self-hosted environments on AWS and Google Cloud**

Memory stores in Claude Managed Agents (beta) are unavailable to self-hosted sessions on two platforms. On Claude Platform on AWS, attaching one to a session on a `self_hosted` environment is rejected at session create. On Claude Models on Google Cloud (Anthropic managed), they aren't supported for sessions on self-hosted environments either. Both platforms attach memory stores as usual in `cloud` environments.